An online store counts completed warehouse lookups by tallying every tool result that shows up on its agent's event stream. The tally is higher than the number of results that the warehouse service logged as sent, and the developer suspects a duplicate-send bug.

The mismatch can be normal with async tools in Claude Managed Agents (beta, header `managed-agents-2026-04-01`). With this setting, the agent makes tool calls from short scripts that it writes and keeps working while they run. A `user.custom_tool_result` event, which carries the result of a custom tool call, has three possible authors in such a session. The client can send it, the server writes it when it closes a call (such as at an interrupt), and a script can send it.

The store's client should stop treating each of these events as its own. For a count of what it sent, its own records are the place to look.